An event organizer's registration tool lets attendees tick several workshops. Its developer, Omar, has been joining the picks into one comma-separated string and splitting it again on his Model Context Protocol (MCP) server, because he assumed that an answer could hold only one simple value.

MCP proposal SEP-1330, created on 2025-08-11, addressed this for elicitation, where a server asks the user for input. It proposed adding array as an `additionalProperty` type in `ElicitResponse`, so that multiple selected enum values can be returned to the server. In the proposal's TypeScript `ElicitResult` interface, `string[]` is the new type:

```typescript
content?: { [key: string]: string | number | boolean | string[] };
```

With a multi-select enum for the question, Omar's server can receive the workshops as an array of strings. SEP-1330 is a historical record, and the current MCP specification holds the authoritative requirements.